**Amazon S3 bucket for EFS: choices to make first**

The Amazon S3 bucket used by Enterprise Frontier Safeguards (EFS, beta) on Claude Platform on AWS needs a cloud account and a region, both chosen before you start. Anthropic recommends `us-east-1`. Check also whether your AWS organization blocks outside accounts with resource control policies (RCPs). If it does, ask early for an exception for Anthropic's AWS account.